Business at a family-run print shop has been level for months. The owner asks for a growth check and wants two things: no string of permission prompts before any numbers appear, and no alarm over a quiet period.

Two rules in the growth-pulse skill of Anthropic's Small Business plugin address these. First, Claude is told not to ask permission before pulling data from connected tools, because the owner already invoked the skill; the instruction is to run it. Second, Claude is told not to manufacture urgency. If growth is steady, the pulse (the skill's growth report) should read as steady. For the print shop, that means the data pull starts without a permission question and a level period is described as level.